A platform engineer at a game studio sees Claude report in Slack that a call to a build server was refused. Claude's outbound traffic goes through a proxy the studio runs itself, and she wants to know which rule stopped the call and who was in the thread.

Claude Tag network events, the entries in the **Network events** export on the **Activity** page, answer that. For a self-hosted Agent Proxy, Anthropic can keep an event, on a best-effort basis, when it allows a request and for most requests it refuses. Every event holds:

- the host and the time
- for a check on one request, the method and the path without the query string
- Anthropic's decision and any refusal reason
- the rule and credential that applied, including the credential's name
- IDs for the session, its Slack threads, the members who posted in them, and the Claude accounts that own and started the session

No event holds headers.